**Q: Second round of compaction. Do I stack both summary blocks?**

Send only one. In Claude API on-demand compaction (beta `compact-2026-09-04`), a request that carries more than one `compaction` block returns a 400.

The current block, which holds the signed summary, must stay first in the history on every request after you adopt it. When the conversation needs compacting again, build a request that starts with that current block and add the field:

```json
"compaction": {"type": "summarize"}
```

The response gives you a new block. From then on, send only the newest block in first position and leave the older one out.